"I added the host to the key's list, so why can't the agent get through?" asks a developer whose museum-ticketing agent calls a booking API from a locked-down sandbox on Claude Managed Agents.

Two networking layers are involved, and both are required. On a vault's `environment_variable` credential, `networking.allowed_hosts` controls which requests use the secret. It does not control which requests are allowed to leave:

```json
"networking": {
  "type": "limited",
  "allowed_hosts": ["api.booking.example.com"]
}
```

Reachability is decided at the environment level. The environment's networking must either be `unrestricted` or list the host in the environment's own `allowed_hosts`. The developer changed only the credential, so the fix is to add `api.booking.example.com` to the environment's list as well. The reverse gap also breaks things: a domain missing from either layer makes the secret-substituted request fail.